**Does Anthropic's algorithmic-art skill come with sample philosophies, and can I take their length as the model?**

It includes five, but they are shorter than the real thing should be. The `algorithmic-art` skill in `anthropics/skills` gives these example algorithmic philosophies (aesthetic movements later expressed as p5.js code): "Organic Turbulence", "Quantum Harmonics", "Recursive Whispers", "Field Dynamics" and "Stochastic Crystallization". Each one pairs a one-line philosophy with a short passage on its algorithmic expression.

A note after the examples warns about length: "These are condensed examples. The actual algorithmic philosophy should be 4-6 substantial paragraphs."